**`append` with the `claude_code` preset in the Claude Agent SDK**

`append` is an optional addition to the `claude_code` preset, the Claude Agent SDK setting that loads the Claude Code CLI's system prompt. It places the developer's own instructions after the preset's text. Nothing is removed, so the preset's tool guidance and safety rules stay in place, which makes this the lowest-risk customization. It fits a CLI or IDE-like coding tool, watched and steered by a human, that also needs product-specific rules such as coding standards, output format or domain context.